**The row menu on the "Inventory" tab**

Each row on the "Inventory" tab of Claude's Organization settings > Plugins & skills (Team and Enterprise plans) ends in a menu button for managing that skill or plugin. The menu lets you:

- View details and files.
- View version history.
- Choose how the item is offered under Default access: Available to install, Installed by default, Not available, or Required.
- Set access for specific groups under "Group access…".
- Copy a link to share with users.